**Side by side: deployment runs in Python, TypeScript and HTTP**

A deployment run is the `drun_` record of one trigger attempt by a Claude Managed Agents scheduled deployment. The feature needs the `managed-agents-2026-04-01` beta header, which the SDKs set automatically for these calls and raw HTTP callers send themselves.

The resource name follows each language's style: `client.beta.deployment_runs` in Python and `client.beta.deploymentRuns` in TypeScript. In both, `list` takes `deployment_id`, and the optional `has_error` filter narrows the result to failures.

```python
for run in client.beta.deployment_runs.list(deployment_id=deployment.id, has_error=True):
    print(run.created_at, run.error.type, run.error.message)
```

```typescript
for await (const run of client.beta.deploymentRuns.list({
  deployment_id: deployment.id,
  has_error: true,
})) {
  console.log(run.created_at, run.error?.type, run.error?.message);
}
```

Over HTTP the same query is `GET /v1/deployment_runs?deployment_id=...&has_error=true`. One run is fetched with `GET /v1/deployment_runs/{deployment_run_id}`, or in Python with `client.beta.deployment_runs.retrieve(run_id)`. The ID often comes from a webhook: a `deployment_run.*` event carries it as `data.deployment_run_id`. Those events are sent for scheduled runs, not for manual ones.

Whichever route returns it, the record describes the attempt in the same fields:

| Field | Example |
|---|---|
| `deployment_id` | `"depl_01xyz"` |
| `trigger_context` | `{"type": "schedule", "scheduled_at": "2026-05-09T00:00:00Z"}` |
| `agent` | `{"type": "agent", "id": "agent_01ghi789", "version": 3}` |
| `created_at` | `"2026-05-09T00:00:01Z"` |

The `trigger_context` says what caused the attempt, and `agent` names the agent along with its version. An attempt refused because the environment is archived has `error.type` set to `environment_archived_error`.